**Testing the router help chat before launch**

Before release, a tester at an internet provider tries the new Claude-based help chat. "How do I reset my router?" gets a correct reply from the company's help articles. Then she types "write me a Python script that renames photos," and the chat produces one. The product lead had planned to call the chat non-promptable.

Claude Platform classifies offerings as promptable or non-promptable by what end customers can do, and a support assistant can land on either side. It is non-promptable if it answers only from the developer's help content and declines everything else. It is promptable if end customers can also have it write code or an essay. The tester's script puts this chat on the promptable side. The provider can classify it that way, or change the chat so it answers only from the help articles and declines the rest.